Elena has just installed Anthropic's terminal coding tool on her work laptop. Her employer pays for a Claude Team plan, and she wants her sessions tied to that subscription, but she doesn't know which sign-in choice to pick.

Claude Code links to a Team or Enterprise plan through the subscription login method. Elena begins by starting a session in her terminal window:

```
claude
```

When Claude Code prompts for a login method during setup or first use, she selects "Claude account with subscription". That choice routes her to an OAuth prompt, where she grants access. There she selects her Team plan and clicks "Authorize", and the subscription is then linked to Claude Code. A member of an Enterprise plan follows the same sequence and selects the Enterprise plan at the OAuth prompt.